# Troubleshooting an alerts tool in a TypeScript MCP server

These entries concern `get_alerts`, the tool in the Model Context Protocol (MCP) weather server that reports National Weather Service (NWS) alerts for a US state. It is built with the TypeScript MCP SDK 2.0.0 or higher.

**An older client does not accept the output schema.** Check whether the schema, which declares the shape of the tool's result, starts with an array. Clients using protocol version 2025-11-25 or earlier require an object at the top level. Wrap the list: `z.object({ alerts: z.array(...) })`.

**Nulls appear although defaults are set.** NWS does not leave empty alert fields out. It sends them with the value null, so a default that triggers only on a missing key never applies. The `??` operator catches the null:

```typescript
event: feature.properties.event ?? "Unknown",
```

**The tool fails with "Unable to fetch alerts for ...".** The handler throws this when its NWS request produced no data:

```typescript
const stateCode = state.toUpperCase();
const alertsUrl = `${NWS_API_BASE}/alerts/active/area/${stateCode}`;
const alertsData = await makeNWSRequest<AlertsResponse>(alertsUrl);

if (!alertsData) {
  throw new Error(`Unable to fetch alerts for ${stateCode}.`);
}
```

Here `NWS_API_BASE` is `"https://api.weather.gov"`, and `makeNWSRequest` is the server's fetch helper, which returns null on failure. A state with no active alerts should not cause this error, because that case is an empty list.

**Read-only annotations are set, and the host still asks for confirmation.** Annotations can inform a host (the connecting application) that a tool only reads data from an outside service, which allows the host to skip confirming each call. They are hints rather than guarantees, and a host is meant to rely on them only for trusted servers.